Web search, a stable tool in the Claude API, gives Claude direct access to web content in real time. A model's knowledge cutoff is the point where its training data ends, and the tool lets a supported model such as Claude Opus 5.6 (`claude-opus-5-6`) answer with up-to-date information from beyond that point. The response also carries citations, which identify the sources drawn from the search results, so a reader can see where an answer came from.